**Half our services send `{"type": "adaptive"}` to Claude Fable 5.1 and half send nothing. Is that a bug?**

*I'm worried they act differently, or that the mismatch hurts caching.*

It's harmless. Claude Fable 5.1 thinks by default, and on any Claude model that does, these two Messages API requests are treated as equivalent, in behavior and in caching:

```json
{"model": "claude-fable-5-1", "thinking": {"type": "adaptive"}}
```

```json
{"model": "claude-fable-5-1"}
```

(Other request fields are left out above.) Both give adaptive thinking, where Claude determines whether and how much to think. The equivalence ends on models whose default is off. Point those same services at Claude Opus 4.8 or Claude Sonnet 4.6, and the half that omit the field would get no thinking.